Suppose an application answers a `run_command` call and, in that follow-up, sends a `tools` array listing only its own tools. If Claude had requested `web_fetch` in the same parallel group, the Claude API is still holding that server call and needs its definition, so the original array has to be sent unchanged. Otherwise the request fails with a 400 whose message ends ``but no `web_fetch` tool was provided``.